Age 40 is the threshold at which a release comes under additional federal requirements. For an employee 40 or over, those requirements reach four things: the consideration period, the revocation period, required advisements and, only where a group is being terminated, disclosures about the decisional unit. The law in question is OWBPA, as described by the `termination-review` skill in the employment-legal plugin of Anthropic's claude-for-legal repository, which collects the employee's age among its basic facts for this purpose.